# How to connect GitHub Enterprise Server to Claude Code by hand

GitHub Enterprise Server (GHES) is a self-managed GitHub instance, and Claude Code supports it on Team and Enterprise plans. The connection runs through a GitHub App. The guided setup creates that app through a browser redirect, which some network configurations block. Manual setup covers that case. You need the Owner or Primary Owner role in your Claude organization and permission to create GitHub Apps on the instance.

1. In claude.ai, go to **Organization settings > Git providers** and find the GitHub Enterprise section.
2. Click **Connect** or **Add instance**, then choose **Add manually** rather than **Set up automatically**.
3. On the GHES instance, create the GitHub App yourself, with the permissions and webhook events that Claude Code requires.
4. Fill in the form: a display name, the GHES hostname with an optional port, and five values from the app, namely its ID, client ID, client secret, webhook secret and private key. Two further fields are optional: a custom CA certificate and read replica hostnames.
5. Click **Add configuration**. Claude generates the app's webhook URL when the connection is saved, so the URL isn't available before this step.
6. Open the connection's **More options** menu and select **Copy webhook URL**.
7. Paste the URL into the app's webhook settings on GHES, and set the webhook secret there to the value you typed into the form.

**If you left out a permission or event.** Add it in the app's settings on the GHES instance. The change doesn't reach installations right away: GitHub asks an owner of each installation to approve the new permissions, and until that owner approves, the installation continues with the permissions it had before.